Cyera, a cybersecurity company with roughly 1,500 employees, reached 88% weekly active usage of Claude Enterprise, according to Anthropic's case study of the company. The usage includes its newest hires. Steve Klementowski, Cyera's VP of AI, gave an example involving an RFP (request for proposal): "We had someone three weeks into the job respond to a 60-page RFP using Claude to give it an initial pass."